# How 1Password for Claude handles a sign-in

Browser tasks often stop at a login page. 1Password for Claude gets Claude past that point with logins the user has already saved in 1Password, and it does so without showing Claude the password or one-time code. The integration is in beta for paid plans (Pro, Max, Ultra, Team, Enterprise) using Claude Desktop on macOS. It requires Claude in Chrome and is off by default on Team and Enterprise plans.

**The request.** On reaching a login page, Claude does not ask the user to type anything. It asks 1Password for the credential, and 1Password displays the exact vault item being requested. In one prompt the user approves that item, swaps in another login, or denies the request, and confirms the choice with biometrics.

**The fill.** Once the user approves, 1Password enters the login directly on the page. The values travel through a secure channel that 1Password handles, outside Claude's view. Credentials remain encrypted in 1Password and under the user's control.

**What Claude learns.** Claude knows which login it used for the task. It cannot see the user's passwords, one-time codes, or the contents of the vault. The password and any one-time code never enter Claude's context, Claude's memory, or Anthropic's systems.

**The check afterward.** When a login has been filled, 1Password verifies that no credentials were exposed on the page. Should the submission fail, 1Password clears the values it filled before it hands control back.